A tutoring-schedule platform has services in six languages, and an engineer is reviewing a change that passes the Google project and workspace to each Claude client in code. The spelling copied from the Python service doesn't match everywhere.

The clients for Claude Models on Google Cloud (Anthropic managed), the Anthropic-operated Claude API reached through a Google Cloud project, are in beta and name these constructor values by language:

| Language | Project | Workspace ID |
|---|---|---|
| Python, Ruby | `project` | `workspace_id` |
| TypeScript, PHP | `project` | `workspaceId` |
| Go | `Project` | `WorkspaceID` |
| C# (on `GoogleCloudClientOptions`) | `Project` | `WorkspaceId` |

Go ends in a capital `D` and C# in a lowercase `d`. In Go the fields look like this:

```go
client, err := googlecloud.NewClient(ctx, googlecloud.ClientConfig{
    Project:     "tutoring-scheduler",
    WorkspaceID: "wrkspc_...",
})
```

A value passed to the constructor wins over environment variables such as `ANTHROPIC_GOOGLE_CLOUD_WORKSPACE_ID`.